The default endpoint conventions from the 2025-03-26 MCP (Model Context Protocol) authorization specification are what the Claude.ai client falls back to when a server has no Protected Resource Metadata (PRM) and root-based authorization server discovery also fails. A draft announcement in Anthropic's anthropics/claude-ai-mcp repository notes that these endpoints are relative to the server's origin, so the server's path is not part of them. For the example server `https://mcp.example.com/v1/mcp`, they are:

- Authorization: `https://mcp.example.com/authorize`
- Token: `https://mcp.example.com/token`
- Registration: `https://mcp.example.com/register`